Amara teaches an online dance course and has hired a developer, Felix, to capture both the music and one instructor's camera from each Zoom class. His bot is already in the meeting with raw recording started, and he needs the calls that deliver the media.

For the Zoom Meeting SDK for Linux, the quick start in the meeting-sdk/linux skill (partner-built Zoom plugin, GitHub repository anthropics/knowledge-work-plugins) subscribes to each stream after `StartRawRecording()`, the call that enables raw data access:

```cpp
// Subscribe to audio
auto* audio_helper = GetAudioRawdataHelper();
audio_helper->subscribe(new MyAudioDelegate());

// Subscribe to video
IZoomSDKRenderer* video_renderer;
createRenderer(&video_renderer, new MyVideoDelegate());
video_renderer->setRawDataResolution(ZoomSDKResolution_720P);
video_renderer->subscribe(user_id, RAW_DATA_TYPE_VIDEO);
```

Audio takes one step: the helper's `subscribe` receives an audio delegate object. Video takes three: create an `IZoomSDKRenderer` with a video delegate, set the resolution to `ZoomSDKResolution_720P`, and subscribe with a `user_id` and `RAW_DATA_TYPE_VIDEO`. Felix passes the instructor's `user_id`.